The last visible words in a eulogy-writing helper are half a sentence about a fishing trip. No usable token is available, and the developer wants `claude-opus-4-8` to carry on from that exact phrase when a new message asks it to continue.

The helper uses Resumable Messages, a Claude API beta (header `resumption-2026-10-08`). When a turn is continued with a new `user` message in place of a token, `claude-opus-4-8`, like the other supported models, doesn't see the incomplete block. To make the half sentence visible, copy its text into a `text` block and place that block at the end of the `assistant` message.

Check the turn for `connector_text` blocks as well. Remove each one that has no tool call and no `fallback` block after it, and do this before sending the request.